A request that archives a workspace through the Claude API can carry a version string such as `2026-10-21`, and it can carry an array of `AnthropicBeta` values. The version string travels in the `anthropic-version` header, while the array travels in `anthropic-beta`. The beta Archive Workspace endpoint marks each of these headers as optional.

```
-H 'anthropic-version: 2026-10-21'
```